Six hundred science-fair abstracts arrive each spring, and each needs the same check against the entry rules. The competition's developer is sketching a queue that would hand batches to several agents.

Dynamic workflows in Claude Managed Agents cover jobs that use more than one agent or have many pieces: reviewing hundreds of documents, cross-checking many sources, or repeating one step across many items. Two additions to the agent config turn them on. One is this setting:

```yaml
multiagent: {type: "multiagent_20261001", workflows: {type: "enabled"}}
```

The other is a system prompt line stating which kinds of tasks call for a workflow run, for example "Use a workflow run when screening a large set of abstracts."

Every agent in a run uses tokens, so the session needs a budget. The budget's amount is in cents: "500" is $5.